A wholesale coffee roaster ranks prospects partly by how well their business suits bulk orders. In HubSpot that part of the score came out the same for nearly everyone, and she can't see why.

Anthropic's Small Business plugin explains this in `crm-of-record.md`. To score company fit in HubSpot, a skill needs the contact's associated company record, which is a second hop away from the contact. When that association is missing, the company-fit dimension silently scores flat.

Zoho CRM is built differently: a lead carries its own company name in a plain `Company` field, so fit can be read straight off the lead with no hop. The file concludes that where Zoho is the CRM of record, company fit is more reliable, not less. Salesforce also has a plain `Company` field on the lead, and on a contact the company comes from `AccountId` → `Account.Name`.